The Report tag of the Zoom Virtual Agent API contains five operations, and every one of them is a GET request under the prefix `/virtual_agent/report/`. Their summaries use the abbreviation ZVA, short for Zoom Virtual Agent. Together they cover ZVA engagements, query details, variable details, surveys and transcripts, according to the Virtual Agent reference in the partner-built Zoom plugin for Claude.